**Reading an access log: five Claude API requests, line by line**

An outbound proxy recorded these calls from a back-office service to the Claude API. The file ID is shown as a placeholder. Each line can be identified from its method and path alone.

```
1  POST    /v1/files
2  GET     /v1/files/{file_id}/content
3  DELETE  /v1/files/{file_id}
4  GET     /v1/skills/skill_abc123/versions/1
5  DELETE  /v1/skills/skill_abc123/versions/1
```

Line 1 is UploadFile in the Files API: the service sent a file to the platform with a `POST` to the bare collection path. Line 2 moves data in the opposite direction. The `/content` suffix marks it as DownloadFile, which returns what the file contains.

Line 3 drops the suffix and changes the method. A `DELETE` addressed to a file's own path is DeleteFile, so the service removed that file.

Lines 4 and 5 belong to the Skills API, which manages skills and the versions of each skill. Both lines share one path, ending in a specific version of skill `skill_abc123`. The `GET` is GetVersion and the `DELETE` is DeleteVersion, so the service looked at version `1` and then deleted it.

An operator skimming line 5 might conclude that the whole skill was targeted. The path says otherwise. A request aimed at the skill itself stops at the skill ID: `GET /v1/skills/skill_abc123` would be GetSkill, and `DELETE /v1/skills/skill_abc123` would be DeleteSkill. Both single-item paths in the Skills API accept the same two methods, `GET` and `DELETE`, so the trailing `/versions/{version}` segment is the part that tells a reader which object was read or removed.